"Offer Enterprise Frontier Safeguards on Amazon Bedrock" is the title of the guide for companies that provide Enterprise Frontier Safeguards (EFS) to their own customers. It is separate from the setup instructions for an organization that uses EFS on Bedrock itself, and a company offering EFS to customers follows it in place of those instructions. EFS is a beta feature on Amazon Bedrock.